Researching one named company that has visited a website calls for its firmographics (facts describing the company), its engagement history, the contacts on file, any recent intent signals and a recommended next move. The Leadfeeder plugin for Claude gathers these five elements from Leadfeeder into one deep, structured company brief. The skill that does so is `visitor-company-brief`, or Visitor Company Brief.